**Actions on `connector` and `all_connectors` grants**

`connector` and `all_connectors` are resource types for RBAC (role-based access control) role permissions in the Claude API; the first names one connector by `connector_id`, and the second has no identifier field. Grants on either type can carry three kinds of `action`: a tool-access action (`use` or `always_allow`), the scope action (`grant`), or an authentication-method action (`interactive` or `managed`). They are returned by List RBAC Role Permissions, an endpoint available to Claude Enterprise organizations only.

```json
{
  "action": "managed",
  "resource": { "type": "all_connectors" },
  "type": "rbac_role_permission"
}
```